The platform you run on decides how you prove your identity when fetching records of Anthropic's access to your data. On Claude Platform on AWS, you sign each Activity Feed request with AWS credentials in place of a Compliance API key. Anywhere else, reading these Access Transparency events (type `anthropic_access`) starts with setting up the Compliance API and then creating a key able to read the Activity Feed: a Compliance Access Key or an Admin API key.